**Am I right that even a design that clears everything in Binder Gauntlet, hand checks included, still can't be called a binder?**

You are right. The Binder Gauntlet guide in Anthropic's anthropics/life-sciences repository says that miniprotein designs surviving the hand checks are candidates for expression and a binding assay, and no more than that. A qualified protein scientist decides which of them go to the bench. The guide states that the assay is the first point at which anyone can say that a design binds. This fits its warning to readers that a confident structure prediction does not prove binding.